**Reading a local session transcript in the Claude Compliance API**

The Claude Compliance API has an operation named "Retrieve local session messages". Its job is to read the transcript of one local session. The operation uses the GET method at this path:

```
GET /v1/compliance/apps/sessions/local/{local_session_id}/messages
```

The path can be read from left to right. It begins with `/v1/compliance`, continues through `apps`, `sessions` and `local`, and then reaches the placeholder `{local_session_id}`, which stands for the session being read. The final segment, `messages`, names what is retrieved from that session. Because the path holds a single session identifier, each call concerns a single local session.

A transcript here is made of turns, and each turn belongs to either the user or the assistant. The API reference gives the object for one of these turns the name `MessageListResponse` and describes it as "A single user or assistant turn in a local session transcript." Although the word "List" appears in that name, the object represents one turn and not the whole transcript.

The default order of the transcript is oldest-first. In that order, the earliest turn of the local session comes at the start and later turns follow it, so the messages read in the sequence in which the conversation took place.